**Q: Do any MCP servers accept Workload Authorization Grants yet, and what does accepting one get them?**

Datadog and PostHog both support Workload Authorization Grant (WAG) in their MCP servers, according to Anthropic's December 8, 2026 announcement. In the WAG standard, which is open and built on OAuth, an MCP server's role is to accept the grants that agent platforms issue. Doing so lets agents take actions in the server, and every request is tied to a specific agent. That addresses a weakness Anthropic identifies in credentials that aren't tied to a single agent, where a system can't tell which agent is calling.